**Stable and early-access plugin channels in Claude Code**

*Q: We'd like a small pilot group to try new versions of our internal Claude Code plugins before everyone else does. How would we set that up?*

Host two marketplaces (plugin catalogs) that point at different refs of the same plugins, then register a different one for each group through managed settings. The stable group receives this:

```json
{
  "extraKnownMarketplaces": {
    "stable-tools": {
      "source": { "source": "github", "repo": "your-org/stable-tools" },
      "autoUpdate": true
    }
  }
}
```

Your pilot group gets the same setting for the second marketplace, for example `latest-tools`. To deliver different settings to each group, use a separate managed settings file or MDM profile per group's devices, one Claude apps gateway policy per group, or, on an Enterprise plan, per-group server-managed settings.